A build that hangs forever leaves its tool call marked as running forever, since with async tools on the Claude Messages API the application runs the work and the API measures no timeout. Put a time limit on each piece of background work. Make it interruptible too: when the application shuts down, the work and the child processes it launched should halt. Anthropic's Python loop signals this with a shared `threading.Event` that the slow function checks.

```python
stop = threading.Event()  # the slow function watches this
# on exit from the loop:
stop.set()
```